When a request to turn a disabled Claude API key back on fails, error handling has two kinds of failure to cover. One kind is the general HTTP errors that any Claude API method can return. The other is the set of codes specific to the beta Enable API Key endpoint (`POST /v1/organizations/api_keys/{api_key_id}/enable`), for example `api_key_requester_unconfirmed`. A client reads those specific codes from the response body at `error.details.error_code`.